GleanMark, a plugin in the Claude marketplace that gives Claude live access to U.S. trademark filings, names four audiences in its listing. It is "Built for trademark attorneys, paralegals, brand owners and researchers." The stated users therefore include legal professionals, namely attorneys and paralegals, as well as people who own brands and people who research trademarks.